Every night a data engineer at a research hospital restarts a stalled import job, and every night it stalls again. The restart clears the visible problem but she still doesn't know why the job hangs.

Her question belongs to Step 3, Diagnose, of the `/debug` skill in the Engineering plugin, which Anthropic publishes in its knowledge-work-plugins repository on GitHub. The skill runs a four-step debugging session, and Diagnose comes after Reproduce and Isolate. It sets three tasks:

- Form hypotheses and test them.
- Trace the code path.
- Identify the root cause, "not just symptoms".

The stall is the symptom, and the root cause is the reason it occurs. She invokes `/debug` followed by a description of the hanging job. The skill's Debug Report has a Root Cause part that explains why the bug occurs.